A team that has run custom research with Morning Consult may want to question that research together with the company's syndicated data on brands, audiences, industries and the economy. Inside Claude, this is what the Morning Consult plugin in the Claude Marketplace is for: it takes questions that range over the syndicated brand, audience, industry, and economic data as well as the custom work.